**Deleted a project via Compliance API. A scheduled task is still running. Bug?**

If the project was in the new projects experience, this is expected behavior. Delete project in the Claude Enterprise Compliance API ends some of the project's scheduled tasks, while others can keep running after the project is gone. To stop the survivor, ask the user who owns the task to delete it in claude.ai.

Classic projects differ in degree: there, Delete project does not delete the project's Cowork scheduled tasks at all, and no Compliance API endpoint deletes them. The remedy is the same in that case, since the task's owner can delete it in claude.ai.